**Claude Desktop has a setting offering "Stable" or "Latest." What's the difference, and which should I pick?**

That setting is the release channel, which decides which version of Claude Desktop you get when the app updates on Mac or Windows.

**Stable** is the default. New versions arrive less often and after more testing, so it's more reliable. Fixes and new features can reach you a few days later than on Latest.

**Latest** gets a new version about once a day. You receive fixes and features sooner, but it can be less reliable than Stable.

Choose Stable for reliability and Latest for speed. Be aware that returning to Stable later keeps your Latest version installed until a newer Stable version comes out.